A jump from $260 to $360 in monthly Claude API credits is what one extra Premium seat brings to a team that started with three Standard and two Premium seats. The higher figure arrives in the next cycle and remains below the $500 cap. The numbers illustrate how the pooled monthly API credits on a Claude Team plan track the seat count.